How much more will it cost to let old reasoning be discarded? The developer of a 3D-printing design assistant on Claude Fable 5.2 needs an answer. Her harness edits an earlier message only when a user renames a part, and those edits make the Messages API reject requests because later thinking blocks become invalid.

She is considering setting `thinking.block_binding.prefix_mismatch_behavior` to `"drop_block"` (beta, `thinking-binding-controls-2026-08-01` header), which drops the invalid blocks instead.

Dropping thinking can raise output token use. In Anthropic's testing, when earlier thinking was dropped on every turn, Claude Fable 5.2 thought again and used more output tokens. That result is the worst case. The actual increase depends on how often the harness edits earlier turns, and renames are occasional in her product. She gets her number by measuring output tokens on her own tasks before relying on the setting.